Rosa, a freelance web developer, has been working in one Claude Code session for three hours. She worries that each new question costs as much as processing the whole afternoon's conversation from scratch, so she keeps starting fresh sessions and re-explaining her project.

Prompt caching in Claude Code already addresses her concern. Without it, the API would reprocess the full history on every turn. With it, the API reuses what it has already processed, bills that re-read at the cached token rate, and fully processes only what changed. The result is a faster and more cost-efficient session.

Rosa has nothing to set up, because Claude Code handles caching unless it has been disabled. She can keep her long session going. The exceptions are actions that invalidate the cache, such as switching models, and periods of inactivity long enough for cache entries to expire.